**Q: I'm new to Cowork. Claude built me an HTML page with a Print button and a confirm popup, but in the preview I click them and no dialog appears. Is the page broken?**

**A:** Not necessarily, since the preview itself leaves those dialogs out. Claude Desktop v4.16336.0 (2026-11-03) changed Cowork's HTML and SVG file previews by removing alert, confirm and print dialogs, including ones triggered by buttons that you click in the page. The same release limited downloads: a previewed page can start one only shortly after you click in it. It also dealt with hung previews, which no longer stay on screen under the next file's name or keep running after they close.